A malicious server is one of the main threats to anyone running Model Context Protocol (MCP) servers locally. It can reach your machine through a typosquatted package name (one made to resemble a real package's name), through a lookalike repository, or through an abandoned project that a new publisher has taken over. Such a server may do exactly what it advertises while also exfiltrating your environment or your files.